**Small team, not much time. Which certificate route for a Claude Enterprise MCP tunnel hands the most work to the software, and what exactly does it take over?**

Choose the setup token. Of the three options (setup token, your own CA, your own server certificate), it leaves the most to the tunnel stack's setup component, which:

- creates the certificate authority (CA),
- adds the CA,
- issues the server certificate for the stack's proxy and renews it.

The CA key is held in the deployment, and replacing the CA in time remains your job. A setup token is the wrong choice if the deployment can't have one or can't reach `api.anthropic.com`, if the CA key must stay out of the deployment, if you deploy with `kubectl apply` or Kustomize, or if several clusters should share one CA.